Chaining `.withResponse()` onto `client.messages.create()` in the Anthropic TypeScript SDK changes the result into an object with two fields. `data` holds the parsed message, and `response` holds the raw `Response`. The body is normally read and parsed before the method returns. With `stream: true` or a file download it isn't, and `data` is then the unread stream or `Response`.

```typescript
const { data, response } = await client.messages
  .create({
    max_tokens: 1024,
    messages: [{ role: "user", content: "Hello, Claude" }],
    model: "claude-opus-5-6"
  })
  .withResponse();
console.log(response.headers.get("X-My-Header"));
console.log(data.content);
```